A project lead likes the idea of AI help with the issue tracker but worries that a reply could go public under the project's name before she has read it.

The review-issue command in anthropics/claude-cookbooks (`.claude/commands/review-issue.md`) puts her decision ahead of any change. Claude first presents its review in six parts: Issue Summary (what the issue is about), Classification (its type), Validity Check (whether it is valid or actionable, if checked), Suggested Response (the draft comment), Suggested Labels and Suggested Action (comment, close or something else). It then uses AskUserQuestion, one of the command's allowed tools, to ask whether to post the drafted response, whether to add the suggested labels and whether to close the issue, if closing is appropriate. Action follows only if approved, based on her answers.